Nkechi's mobile app starts long batch updates through a Model Context Protocol server. When the app is closed midway and reopened, it has no idea what happened to the job, because it kept the job's identifier only in memory. MCP Tasks, the extension the app and server both use, is designed to survive this: a task ID is a durable handle, and a client that disconnects or restarts can resume polling with the same ID.

That resilience depends on the client. A client consuming tasks must store task IDs durably, so that polling can pick up again after a crash or restart. Nkechi's fix is to save each `taskId` to persistent storage when the `CreateTaskResult` arrives, then read the saved IDs at launch and call `tasks/get` for each one.